**I figured Claude always replies after I send tool results, so the history can't end on a results message. Am I missing an edge case?**

You're missing two. In an async tool loop on the Claude Messages API, where slow calls run in the background, stored results can have no response after them.

First, the response can be empty. Anthropic's tutorial leaves an empty response out of `messages`, and the loop continues.

Second, the loop can stop before it stores a response, either after an error or after a response that stopped early, for example at `max_tokens`. The program's cleanup step then ends the running calls.

In both situations, further results go into the existing `user` message, with a call's newer result replacing its older one.